`aws` is the partition value to use when you rebuild the CloudFormation template for Enterprise Frontier Safeguards (beta) customer-owned storage in your own tooling. The template, downloaded from the **Create in AWS** step of the Claude Console's **Connect storage** dialog, contains placeholders written as `${…}`. Replace them with your own values as you copy its settings for the Amazon S3 bucket and its KMS key, and put `aws` wherever the partition belongs.